**Troubleshooting Claude artifacts: missing kinds and missing work**

Artifacts are the docs, decks, sheets and other work that Claude builds beside a chat, each with its own page and link.

**I can't make a spreadsheet, whiteboard or dashboard.**
Check your plan. Claude Sheets (in beta), Claude Whiteboards (in beta) and Claude Data, which makes dashboards, come with the paid plans: Pro, Max, Ultra, Team and Enterprise.

**I pay for Max but have no Claude Motion.**
Claude Motion (in beta) belongs to Team and Enterprise, so a paid plan alone does not provide it.

**My organization is on Team or Enterprise, and a kind is still unavailable.**
On those two plans, an owner of the organization decides which kinds of artifacts members can use. Ask an owner. The same person can tell you whether sharing outside the organization is allowed, since owners decide that too.

**A coworker can't find my artifact on Explore.**
Explore (in beta) is where coworkers browse shared artifacts, on the web and in the desktop app. An artifact may show there when it is shared with everyone in the organization, an option on Team and Enterprise. Open Share and look at the Show on Explore setting. When it is off, the artifact stays off the page and your coworker needs the link.

**I don't remember which conversation or device I made it in.**
Open the Artifacts page in the sidebar. It holds everything you have made, wherever you started it, and each item can be reopened from any device.